`total_tokens` appears in every usage row's metrics alongside a finer breakdown in the Usage and Cost Analytics API (beta). An example `usage` object:

```json
{
  "uncached_input_tokens": 1284500,
  "cache_creation": {
    "ephemeral_1h_input_tokens": 0,
    "ephemeral_5m_input_tokens": 215300
  },
  "cache_read_input_tokens": 3200000,
  "output_tokens": 891000,
  "total_tokens": 5590800,
  "server_tool_use": {
    "web_search_requests": 12
  },
  "requests": 4210
}
```

Input is split into uncached, cache creation and cache read tokens. In this example those three plus output tokens add up to the total of 5,590,800. The row also counts requests and web search requests.